Priya runs a Claude agent that spends a full afternoon cataloguing a museum's donated letters. Her first message says to keep each letter's original spelling. Hours later, the agent begins modernizing the spelling.

Her agent uses compaction, which replaces the older messages of a conversation with a summary written by Claude. The summary keeps the gist of the work, but it can leave out a detail the agent needs later, and a rule given at the start is a typical example.

The memory tool in the Claude API fits this problem. It lets Claude save notes in files that sit outside the conversation, so a compaction doesn't touch them and Claude can still read the spelling rule afterward. Only saved details come back, so Priya also tells Claude to save her rules. Her own code does the actual saving and reading of each note.